# Claude for Nonprofits: An Overview

Claude for Nonprofits is Anthropic's offering for nonprofit organizations. Anthropic describes three purposes for it: funding a mission, changing how an organization runs, and building new tools or services for the communities that a nonprofit serves. The company says that the offering was designed in collaboration with nonprofits.

**Plans.** Nonprofits can get Team and Enterprise plans at nonprofit rates, and the deepest discounts go to nonprofits in low- and middle-income countries. On the Team plan, which is for organizations purchasing 2-150 seats, Anthropic lists a nonprofit standard price of $8/user per month and a nonprofit access price of $3/user per month for nonprofits based in low- or middle-income countries. These prices exclude applicable tax and can change at Anthropic's discretion.

**The plugin.** Every verified nonprofit receives the Claude for Nonprofits plugin already installed. Work with the plugin has two stages. The organization first gives Claude its own context. Staff then use the plugin's ready-made skills, which cover four areas: marketing, hiring, fundraising, and donor relations.

**Trust.** Under the heading "Safe for the people you serve," Anthropic names four things meant to help a nonprofit keep the trust that its community places in it:

- advanced permissions
- no training on data by default
- security compliance
- decisions that stay with the nonprofit's team

The second item is stated as a default, and Anthropic words it that way both times the Claude for Nonprofits page raises it.